**Connected but not delivering: Gusto**

"Gusto is connected but returned no employees or pay schedules, so I cannot stage a run against it" is the sample one-line notice for a connection that shows green yet yields nothing. Staging halts when a company with a reported headcount gets an empty roster or empty schedule list, and also when the blockers check throws an error. The owner is offered a spreadsheet route instead. Anthropic's payroll-prep skill (small-business plugin) detects the empty lists by calling `list_employees` and `list_pay_schedules` ahead of staging.